**The `files[]` parameter of Create Skill**

`files[]` is the body parameter that carries a Skill's files to the Claude API's beta Create Skill endpoint, `POST /v1/skills`. Its type is an array of files. The endpoint reads its body as form-data, so the request is sent with the header `Content-Type: multipart/form-data`. In curl, a file is attached to the parameter with the `-F` option:

```bash
curl https://api.anthropic.com/v1/skills \
    -H 'Content-Type: multipart/form-data' \
    -H 'anthropic-version: 2026-10-21' \
    -H "Authorization: Bearer $ANTHROPIC_API_KEY" \
    -F 'files[]=@/path/to/file'
```